A greeting-card company is moving its verse generator to Claude Fable 5.1. A teammate heard that the model's writing is marked in some way and opened a ticket titled "turn on marking and update the parser." The developer assigned to it can't find a parameter to set.

No work is needed. From their September 1, 2026 launch, Claude Fable 5.1 and Claude Mythos 5.1 generated text that carries Anthropic's text watermark. The marking requires no changes to requests or to response handling.

The verse generator therefore sends its requests to `claude-fable-5-1` in the usual way and reads the replies with its existing parser. The birthday rhymes that come back already carry the watermark. The same holds for a Project Glasswing participant that calls `claude-mythos-5-1`. The developer can close the ticket with that explanation.